**`AskUserQuestion` (Claude Agent SDK)**

`AskUserQuestion` is the tool that Claude calls in the Claude Agent SDK when a task has multiple valid approaches and it needs more direction. The tool's input holds Claude's questions in multiple-choice form. The application has two jobs: it displays those questions and options to the user, and it returns the user's selections so that Claude can continue. An example is Claude asking "How should I format the output?" with the options "Summary" and "Detailed".